**Briefing: scopes for account-level channels in Zoom Team Chat**

This briefing covers the endpoint group "Chat Channels (Account-level)" in the granular OAuth scope reference of the Zoom plugin for Claude, in Anthropic's knowledge-work-plugins repository. A granular scope is the permission string listed for an API endpoint. Some endpoints accept a plain scope or a version ending in `:admin`, and others list only the `:admin` version.

*The channel itself.* The resource name is `user_channel`. Getting a channel uses `team_chat:read:user_channel`, updating it uses `team_chat:update:user_channel`, and deleting it uses `team_chat:delete:user_channel`. All three also come with `:admin`. Batch deletion has its own scope, `team_chat:delete:channels` or `team_chat:delete:channels:admin`.

*Members.* Listing members uses `team_chat:read:list_members` and inviting them uses `team_chat:write:members`, each in plain or `:admin` form. Removal is narrower. Removing one member and batch removing members from a user's channel share a single listed scope, `team_chat:delete:member:admin`.

*Administrators.* Every endpoint here is admin-only. The list of administrators needs `team_chat:read:list_administrators:admin`, promotion of members needs `team_chat:write:administrator:admin`, and batch demotion needs `team_chat:delete:batch_administrators:admin`.

*Retention, logs and public channels.* These endpoints also list nothing but admin scopes. A channel's retention policy is read with `team_chat:read:retention:admin` and changed with `team_chat:update:retention:admin`. Channel activity logs need `team_chat:read:list_channel_activity_logs:admin`, and the list of the account's public channels needs `team_chat:read:list_channels:admin`.